**Bedrock, Vertex and Foundry sessions in Claude Code 2.1.268**

Claude Code sessions on Bedrock, Vertex and Foundry changed in two ways in version 2.1.268, both to match first-party sessions. First, the system prompt delivers environment, model and settings details as attachments. Second, the tool list stays byte-stable across a conversation, meaning its contents are not rewritten partway through; tools that connect late load deferred instead.